**Q: I noticed the Dockerfile in the Claude apps gateway AWS bundle copies our config into the image. Doesn't that bake our credentials in? And how do I change a setting later?**

No credentials go in. The `Dockerfile` in `examples/gateway/aws` builds the runtime image from the prebuilt `linux-x64` binary and copies in two files: your filled-in `gateway.yaml` and the AWS RDS certificate bundle. The config holds no secret values, because every credential resolves at boot through `${VAR}` expansion.

Since the config lives inside the image, editing it means rebuilding under a new tag. The bundle's `setup.sh` script automates that by tagging images with a hash of the file, so a changed `gateway.yaml` gets a new tag.